**Before I write a parser: what does the JSON from the Claude API's Get Deployment Run call look like at the top level?**

The example 200 response from the beta endpoint `GET /v1/deployment_runs/{deployment_run_id}` has eight top-level fields: `id`, `agent`, `created_at`, `deployment_id`, `error`, `session_id`, `trigger_context` and `type`. The `type` value is `"deployment_run"`. Together they form a `BetaManagedAgentsDeploymentRun`, the Managed Agents record of one deployment execution.

```json
{
  "id": "id",
  "agent": {
    "id": "agent_011CZkYqphY8vELVzwCUpqiQ",
    "type": "agent",
    "version": 1
  },
  "created_at": "2019-12-27T18:11:19.117Z",
  "deployment_id": "deployment_id",
  "error": {
    "message": "message",
    "type": "environment_archived_error"
  },
  "session_id": "session_id",
  "trigger_context": {
    "scheduled_at": "2019-12-27T18:11:19.117Z",
    "type": "schedule"
  },
  "type": "deployment_run"
}
```

Three of them, `agent`, `error` and `trigger_context`, are nested objects in this example.